To see Claude Code's permission rules in VS Code, or to add and remove rules kept in user, project and local settings, a user on Claude Code 2.1.269 has a dedicated tool. Rules that come from startup options, rules that apply only to the session, and managed rules remain read-only in it. The VS Code extension calls this tool the Permission rules dialog.